A data manager joining a trial sees SOA, SOC and SAP in one meeting agenda and mixes them up.

Anthropic's anthropics/healthcare repository holds a clinical trial protocol template, in its clinical-trial-protocol skill, whose abbreviation list at 10.3 separates them. SOA is Schedule of Activities, SOC is System Organ Class and SAP is Statistical Analysis Plan.

The same list covers other terms she will meet. On the operational side, CRF is Case Report Form, eCRF is Electronic Case Report Forms, CMP is Clinical Monitoring Plan, DCC is Data Coordinating Center and MOP is Manual of Procedures. On the analysis side, ITT is Intention-To-Treat, ANCOVA is Analysis of Covariance and LSMEANS is Least-squares Means. MedDRA is the Medical Dictionary for Regulatory Activities. Each protocol should trim and extend this list to match the abbreviations it uses.